**`inferenceVertexWorkforceAudience` and `inferenceVertexWorkforceOidc`**

`inferenceVertexWorkforceAudience` and `inferenceVertexWorkforceOidc` are the two managed-configuration keys that set up Workforce Identity sign-in for Claude Desktop on 3P with Google Cloud's Agent Platform (formerly Vertex AI). The first holds the audience of the workforce pool's provider, in this form:

```
//iam.googleapis.com/locations/global/workforcePools/POOL/providers/PROVIDER
```

The second describes the OIDC client that you registered in your identity provider. With both keys distributed, the app presents a **Sign in with Google Cloud** page on first launch.